An HVAC field-service assistant has a simple routing design: contractors who qualify for no data retention go to one Claude Platform workspace, and all other contractors go to a second. Nobody on the team remembers which retention arrangement the company has with Anthropic.

That detail decides whether the design can proceed. For the check of which end customers are eligible for zero data retention (ZDR), Legacy ZDR is a prerequisite when the platform separates traffic by workspace. The requirement is tied to that method of separation, and this team has chosen it. The team should confirm that the company has Legacy ZDR before building on the two-workspace plan. A company that lacks it, or isn't sure, follows Anthropic's guidance titled "If you don't have Legacy ZDR". The other prerequisites, such as accepted **Platform Zero Data Retention terms** and suitable credentials, still apply.